**Q: I've integrated plenty of APIs, and I'm guessing Canva autofill is asynchronous: submit, get a job, poll. Is that how Anthropic's canva-creator skill describes it?**

Yes. The skill's Canva Connect API reference, in the small-business plugin, lists autofill as Enterprise-only. Autofill populates a brand template's variable fields and creates a new design:

```
POST /autofills
{
  "brand_template_id": "<template_id>",
  "title": "Summer Sale — Post 1",
  "data": {
    "Headline": { "type": "text", "text": "Summer Sale: 30% off candles" },
    "ProductImage": { "type": "image", "asset_id": "<uploaded_asset_id>" }
  }
}
```

Each key in `data` names a template field and holds either text or an uploaded image's asset ID. The immediate response is `{ "job": { "id": "<job_id>", "status": "queued" } }`. You poll `GET /autofills/{job_id}` until `status == "success"`. That response includes `result.design.id`, the ID used to export the design.